**Comparison: reading organization info versus sending an invite in the Claude Admin API**

Two Python programs can begin with the identical line, `client = anthropic.Anthropic()`, and still need different credentials in the environment. In a Claude Console organization, looking up the organization and inviting a person show the contrast.

| | Organization info | Invitation |
| --- | --- | --- |
| Call | `client.organization.retrieve()` | `client.organization.invites.create(email=..., role=...)` |
| Credential | A Console Admin API key in `ANTHROPIC_API_KEY` works, as does an access token | By default, only an `org:admin` access token |
| Useful fields | `id`, `name` | `id`, `email`, `status`, `expires_at` |

The lookup needs nothing in code beyond the default client, which reads the Admin API key from its variable. A successful lookup with that key says little about invitations, because inviting a member is a sensitive action with the stricter default.

To move from one task to the other, export the token as `ANTHROPIC_AUTH_TOKEN` and also unset `ANTHROPIC_API_KEY`. When both are present, the SDK and the `ant` CLI choose the key.

```python
import anthropic

client = anthropic.Anthropic()

invite = client.organization.invites.create(email="user@example.com", role="developer")
print(invite.id, invite.email, invite.status, invite.expires_at)

for invite in client.organization.invites.list(limit=10):
    print(f"{invite.id}: {invite.email} ({invite.status})")

deleted_invite = client.organization.invites.delete("invite_015gWxHNr6h6TdRPZTmuCGnn")
print(deleted_invite.id)
```

The three methods under `client.organization.invites` cover sending, listing and deleting. An entry in the list is not necessarily waiting for an answer: accepted and expired invites appear beside pending ones, and `status` distinguishes them. The delete call takes an `invite_...` ID and returns an object with that invite's `id`.